A home-automation dashboard keeps its rules in small text files, and the developer has written four separate helper tools so that Claude can read a file, patch a line, start a new file and add text in the middle. The Claude API's text editor tool, named `str_replace_based_edit_tool`, already covers these jobs with four commands: `view`, `str_replace`, `create` and `insert`.

Whichever command Claude picks, the request reaches the application in one shape: a `tool_use` content block whose `name` is `str_replace_based_edit_tool`. The block's `input` object holds `command`, `path` and the parameters that belong to that command.

```json
{
  "type": "tool_use",
  "id": "toolu_01A09q90qw90lq917835lq9",
  "name": "str_replace_based_edit_tool",
  "input": {
    "command": "view",
    "path": "rules/porch_light.txt"
  }
}
```

One handler that branches on `command` can therefore replace the four helpers. The tool is client-side, so the dashboard's own code performs each file operation.